**Widening a session's allowed sites after it starts**

An agent in Claude Managed Agents (beta) may turn out to need a site that its web tool's filter doesn't permit. No new session is necessary. Once the session is `idle` and free of open workflow runs, update its tool configuration with a longer list; the change takes effect for whatever remains of that session, and the saved agent is left as it was. The field to edit is `allowed_domains` in `agent.tools`, and its counterpart `blocked_domains` can be revised the same way.